**Q: Creating agents and sending events works fine with the stock Anthropic PHP client, so why would the Managed Agents event stream need special HTTP setup? And do I have to reconfigure the whole client for it?**

The session event stream is open-ended, and PHP's default PSR-18 HTTP client buffers responses, so on that stream it never returns. The fix is a Guzzle client in streaming mode, handed to `streamStream()` as its transporter:

```php
$streamingClient = new GuzzleHttp\Client(['stream' => true]);

$stream = $client->beta->sessions->events->streamStream(
    $session->id,
    requestOptions: ['transporter' => $streamingClient],
);
```

You don't need to change the client as a whole. The transporter goes in `requestOptions` on `streamStream()` calls only. Other Claude Managed Agents calls, such as `$client->beta->sessions->events->send()`, stay on the default client.